# Claude Models on Google Cloud (Anthropic managed) as a provider for Claude Desktop on 3P

Claude Desktop on 3P is Claude Desktop configured for third-party inference. One of the providers it can connect to is Claude Models on Google Cloud (Anthropic managed). This service is the Claude API: Anthropic operates it, and Google Cloud handles the billing. An organization with a subscription to the service can connect Claude Desktop on 3P to one of its Claude workspaces.

Three options are easy to confuse, and each has a separate deployment path:

| Option | What distinguishes it |
| - | - |
| Claude Models on Google Cloud (Anthropic managed) | Run by Anthropic, billed through Google Cloud |
| Google Cloud's Agent Platform (formerly Vertex AI) | Managed by Google |
| The Claude API | Bought from Anthropic directly |

Data handling follows the operator. With the Anthropic-managed service, the conversations that users have in Claude Desktop go to Anthropic, and Anthropic's Commercial Terms of Service govern them. Anthropic's BAA (business associate agreement) doesn't cover Claude Desktop on this provider or on Claude Platform on AWS, even when HIPAA readiness is enabled, so protected health information (PHI) has to stay out of sessions that use either one.

Administrators have four places to configure the provider. They can enter the settings in the app itself, push them with MDM (mobile device management), supply them from a bootstrap server, or set them in the Enterprise Admin Console.